`ant beta:sessions:events` supplies two commands used in the NVIDIA OpenShell sandbox quickstart for Claude Managed Agents. The `list` command reads the agent's report by filtering for `agent.message` events:

```sh
ant beta:sessions:events list \
  --session-id "$session" \
  --type agent.message \
  --transform 'content.#.text' \
  --format yaml
```

The `send` command delivers a follow-up user message to the session, with `--session-id "$session"` and `--event '{type: user.message, ...}'`. If the session's OpenShell sandbox has been stopped, that message restarts it.